Milking-parlour staff on a dairy cooperative want a wall screen showing what their herd-records assistant is doing right now. The backend is in Go, and its developer currently calls `Sessions.Events.List` on a timer because he couldn't find a method named `Stream`.

Claude Managed Agents (beta) does stream events in Go, under the name `StreamEvents`. Python and TypeScript call the method `stream`, which is why `Stream` looks like the natural translation. The Go name is the same at both levels where events can be streamed:

```go
client.Beta.Sessions.Events.StreamEvents         // session events
client.Beta.Sessions.Threads.Events.StreamEvents // thread events
```

The first replaces his timer for the whole-session view. The second is the one to use if the screen later follows a single session thread. The matching Python and TypeScript methods are `client.beta.sessions.events.stream` and `client.beta.sessions.threads.events.stream`.